**Recipe: an agent that reviews a release branch**

This recipe uses the Claude Managed Agents beta (header `managed-agents-2026-04-01`) and assumes that an agent, `agent_abc123`, already exists.

**Step 1: create the environment.** CreateSession requires an `environment_id`, so the environment comes first. In the CreateEnvironment body, `name` is the only field marked required, and `description` is an optional string.

```json
{
  "name": "release-review",
  "description": "Used for branch reviews",
  "config": {
    "type": "cloud",
    "networking": { "type": "unrestricted" },
    "packages": {}
  },
  "metadata": { "team": "releases" }
}
```

Two separate choices sit inside `config`. The `config.type` field picks `cloud` or `self_hosted`. The `config.networking` field is a union whose `type` is `unrestricted` or `limited`; the SDK types describe its variants.

**Step 2: create the session with the branch and the task.**

```json
{
  "agent": "agent_abc123",
  "environment_id": "env_abc123",
  "resources": [{
    "type": "github_repository",
    "url": "https://github.com/owner/repo",
    "authorization_token": "ghp_...",
    "checkout": { "type": "branch", "name": "release" }
  }],
  "initial_events": [
    { "type": "user.message", "content": [{ "type": "text", "text": "Review this branch for regressions." }] }
  ]
}
```

Without `checkout`, the repository's default branch is used. To review one exact commit, substitute `{"type": "commit", "sha": "..."}`.

Because `initial_events` is present, this single call delivers the message and starts the agent loop. The array is optional, holds up to 50 events, and takes `user.message` and `user.define_outcome` only.

**Pitfall.** A `system.message` or any tool-result event does not belong in that array. Validation is all-or-nothing, so one such entry sinks the valid events beside it.